**Shipping ready-made instructions with an MCP server**

Sometimes the author of a Model Context Protocol (MCP) server wants connected clients to have good instructions already written, so that nobody has to compose them from nothing. The server can hold such instructions as refined templates that tend to outperform what people improvise for themselves. MCP calls this server feature prompts, and clients pick them up instead of authoring their own text.